A single status line under the Agent card is what the Claude Code chat in VS Code shows for a sub-agent running in the background. Version 2.1.304, released on October 19, 2026, introduced this display and ended the streaming of each step into the chat. Anyone who needs the sub-agent's complete transcript finds it by opening `/tasks`.